# `scim_user_created`, `scim_user_updated` and `scim_user_deleted`

These three activity types in Anthropic's Compliance API cover the lifecycle of users managed through SCIM, the directory provisioning standard. `GET /v1/compliance/activities` returns them.

- `scim_user_created`: a SCIM user was provisioned.
- `scim_user_updated`: a SCIM user was updated.
- `scim_user_deleted`: a SCIM user was deleted.

All three include a required `user_id` string and an `actor`. The fields `id`, `created_at`, `organization_id` and `organization_uuid` are optional on each of them.